A wedding planner in Lisbon already does much of her scheduling in conversation with Claude. One couple's families will fly in on Turkish Airlines, and she wonders whether the airline offers anything of its own that works with Claude. She would like it to come from the airline itself.

The Claude marketplace on claude.com has a listing named Turkish Airlines, which describes itself as "The official Turkish Airlines MCP App." Its tagline reads "Search flights, plan trips, and manage bookings," which matches the work she has in mind. The word "official" in that description answers her question about whose app it is.

To get it, she opens the listing at claude.com/marketplace/plugins/turkish-airlines and selects the button labeled "Add to Claude," which opens in a new tab.